# Decision guide: diagnosing a failed run of the assistant-ui Managed Agents quickstart

This guide covers the spreadsheet-analyst demo in anthropics/claude-quickstarts (`managed-agents/assistant-ui`). The causes given are the likely ones.

**Does the very first request fail?**
- `No agent ID` suggests there is no `claude-lock.json` beside `package.json`, because `ant apply agents environments` hasn't run in this directory or stopped partway. Run it again and read its output.
- A 404 suggests the org lacks Managed Agents access, or the agent in `claude-lock.json` was archived. For an archived agent, `ant apply` says so and `--force` creates a replacement.

**Do clicks do nothing, or does the SSE event stream never connect?** `next dev` will start beside a leftover server, and the two silently split traffic on port 3000.

```bash
lsof -ti:3000 -sTCP:LISTEN               # should print exactly one PID
lsof -ti:3000 -sTCP:LISTEN | xargs kill  # kill strays
```

Keep `-sTCP:LISTEN`, or lsof also matches unrelated processes.

**Does a message stream nothing, with no error?** The streaming gate is probably off, and replies arrive whole. If nothing ever arrives, check DevTools → Network, where `stream` should be a pending `text/event-stream`.

**Is the Allow/Deny gate on `bash` misbehaving?**
- When Approve has no effect, suspect two servers or a raced confirmation. Look for a 400 on `/confirm` and re-open the chat to re-fold the current `requires_action`.
- A gate that reappears means `/confirm` failed and the optimistic settle rolled back. The response body names the real error.
- `400 no non-archived thread is waiting on tool_use_id` means confirmations went out one at a time and raced. Batch them into a single `events.send`.

**Is the chart missing and the session stuck idle?** The tab was closed before the `show_chart` result went out. Re-open the chat, and the controller answers pending custom tools on attach.